Discard the code and redirect to an error page: that is the job of your web server if a callback meant for your mobile app loads in a browser. The sign-in is supposed to be completed on the device that started it, with the app itself receiving the callback. This fallback behavior is a condition of using an app-opening HTTPS redirect URI, the option that Sign in with Claude (in beta) gives mobile apps.